**My OpenAI Agents SDK app relies on agent B taking over completely, with agent A never running again. Will Claude Agent SDK subagents give me that, or do I need something else?**

Subagents alone won't reproduce it. A Claude Agent SDK orchestrator delegates through the `Agent` tool, receives the subagent's results and keeps control, so agent A is still running after B finishes.

How much this matters depends on the app. For a pure router, where a triage agent simply picks a specialist, the difference between handoffs and subagents is small. When "agent B takes over and agent A never runs again" is something your design depends on, consider a thin Python dispatcher instead of LLM-decided routing, so that your own code chooses which agent handles the request.